**Could Anthropic's roles switch off versioning or rewrite my bucket policy?**

*I'm about to grant IAM roles for EFS customer-owned storage and want to know how far they reach.*

No. The IAM roles that Anthropic assumes for an Enterprise Frontier Safeguards (EFS, beta) Amazon S3 bucket can't change the bucket policy, versioning, or the lifecycle rules.

This matters for data under `slab/`. Versions there can be permanently deleted only by the lifecycle rules, provided that versioning is on and the policy keeps its `NobodyHardDeletesSlabVersions` statement, and Anthropic's roles can alter neither condition. The roles can still delete certain objects: the media-erasure role, for example, can permanently delete object versions under `media/`.